The GEO/SRA reference in the nextflow-development skill of Anthropic's bio-research plugin gives Claude two instructions for the period before a download. Claude is always to fetch study info first, so the user can see what data is available. It is then to present the sample groups and sizes and ask, using AskUserQuestion, which subset to download. The example question looks like this:

```
Question: "Which sample group would you like to download?"
Options:
  - "RNA-Seq:PAIRED (42 samples, ~87 GB)"
  - "RNA-Seq:SINGLE (7 samples, ~4.5 GB)"
  - "All samples (49 samples, ~92 GB)"
```